Halfway through the night, the server behind a sheet-music shop restarted. It had already sent Claude thousands of requests for piece descriptions, but the variable holding the reference to that job was gone, and the developer feared having to submit everything again.

Checking on a job in the Message Batches API requires the batch's `id`, a string such as `msgbatch_01HkcTjaV5uDC8jWR4ZsDV8d`. There are two places to get it. The response to the create call includes it, so a program can save it right after submitting. If it was never saved, listing the batches in the Workspace brings it back. With the Python SDK:

```python
import anthropic

client = anthropic.Anthropic()
for message_batch in client.messages.batches.list(limit=20):
    print(message_batch)
```

Once the developer spots the right batch, passing its `id` to `client.messages.batches.retrieve` lets polling pick up again.